# Four Plausible Beliefs About Multiagent Sessions That Are False

Claude Managed Agents (beta) lets a coordinator agent delegate to subagents within one session. Every agent works in a thread with its own event stream, and the session-level stream is the coordinator's primary thread. The following assumptions all sound reasonable, and none of them holds.

**"With the right query parameter, the session stream will show every agent typing."** Live previews, the fragments of text delivered while a model generates, are scoped to a thread. The session-level stream previews the primary thread only, and no parameter makes it carry a child's deltas. Watching a subagent write requires a connection to that subagent's stream at `/v1/sessions/{sid}/threads/{tid}/stream`.

**"`agent.thread_message_received` means a subagent is done."** The event name describes direction from the viewpoint of whichever thread's stream carries it. When the coordinator delegates a task, the primary stream records `agent.thread_message_sent`, and the child's stream records that same task as `agent.thread_message_received`. On a child stream, treating the event as completion can mark a worker finished at the moment it gets its assignment.

**"A terminated thread is a failed thread."** An unrecoverable error is one reason for `session.thread_status_terminated`. Archiving a thread is another. A third is the end of a consultation with the advisor, the model that the primary thread can ask for guidance mid-turn, since the advisor's consultation thread terminates then.

**"Each worker can get its own spending limit."** Per-thread caps do not exist. A session budget is a single cap shared by all the session's threads. As it is reached, threads pause one by one with `stop_reason: budget_reached` and do not halt in unison, so one worker may already be paused while another is still completing the request it had in flight.